`/ai-governance-legal:vendor-ai-review` is the command that invokes the vendor-ai-review skill from the ai-governance-legal plugin in Anthropic's claude-for-legal repository. It accepts a vendor name or an attached contract:

```
/ai-governance-legal:vendor-ai-review openai-enterprise-agreement.pdf
```

The skill's description also says to use it when a user attaches vendor AI terms or makes requests such as "review this AI agreement", "check OpenAI terms", "vendor sent an AI addendum" or "is this AI contract okay".